An auditable moderation verdict shows its reasons. In the Claude Cookbook guide "Content policy enforcement with Claude", the printed trace states the decision, identifies the clause behind any rule that fired, puts the actual value beside each expected one, and ends with the out-of-scope rules. An excerpt from the synthetic ad example follows. The trace comes from the Python call `evaluate(active["rules"], fields, context).explain()`, where `context` is a placement dict with `country`, `state`, `channel` and `advertiser_tier`.

```
DECISION: BLOCK
  ✗ [block] 5.1_nj_gambling_helpline
      scope:
        T  all:
          T  state eq 'NJ'  (actual: 'NJ')
          T  ad_category eq 'gambling'  (actual: 'gambling')
```